Before measuring Claude Code adoption with the Claude Enterprise Analytics API, find out how each group in the organization accesses Claude Code. One access route leaves no Claude Code activity in this API's responses, however much work is done over it, so low figures may reflect the route and not the level of use. That route is Claude Code through Amazon Bedrock.